**Choosing between a terminal and a window for Claude Code**

Work that has to be scripted or automated belongs in the Claude Code CLI, which also serves anyone who simply likes working in a terminal. Watching several sessions in a single window, placing panes next to each other, or looking over changes visually points to the Code tab of the Claude Desktop app. Picking one doesn't rule out the other: the Code tab is a graphical interface to the engine that the CLI uses, and both can run simultaneously on one computer against one project.